**Who to ask when you want your own commercial Claude account removed**

Someone who wants their own account within an organization deleted has three people to turn to: the Primary Owner of the account, an Owner, or the account manager. Contacting one of them is the required step for users of Claude for Work, Claude for Enterprise and the Console. Consumer products such as Claude Free, Pro and Max are covered by separate guidance, so this procedure describes Anthropic's commercial products.